Two modules of an online science course share one planning meeting. The lab-report grader already runs on Claude Fable 5.1, and the quiz-explanation feature has no code yet. Someone worries that the grader's model has vanished now that a newer version exists, and someone else proposes 5.1 for both modules.

The previous-version models are still served on the Claude API: "fable 5.1" is `claude-fable-5-1` and "mythos 5.1" is `claude-mythos-5-1`. The grader can keep its ID. For new work the preference is the 5.2 version of each family, `claude-fable-5-2` or `claude-mythos-5-2`. Claude Mythos 5.2 is limited to verified organizations, and others use `claude-fable-5-2`. The team's Python settings end up as:

```python
GRADER_MODEL = "claude-fable-5-1"   # existing module, still served
QUIZ_MODEL = "claude-fable-5-2"     # new module
```